When a page or alert arrives, someone has to decide what to do with it. One option is to open an incident, and another is to attach it to an incident that already exists. A third is to wait, with a clear condition for rechecking, and the last is to dismiss it once it is verified as noise. Recommending among these four choices for a Rootly alert or alert group is the job of alert-triage, a skill in the Rootly plugin for Claude.